**Secrets and API keys in Claude Tag**

Secrets and API keys in Claude Tag are provisioned by an admin as channel connections. They replace the keys that a Claude Code user would keep in the environment on their own machine, which a session started from Slack can't read. The credentials are added to requests at the network layer, and that step happens outside the sandbox in which the session runs.